For a documentary about Taiwan, a film researcher needs to find still pictures and moving images, and text articles alone will not do. She asks whether Claude can be connected to a news archive that covers both.

The CNA TAIWAN NEWS connector (中央社新聞) in the Claude marketplace lists four search tools for photos and video:

```
cna-photo-search
cna-video-news-search
cna-newscast-search
cna-video-footage-search
```

One, `cna-photo-search`, is named for photos, and the listing says that the connector's data includes more than three million news photos. The remaining three are named for video news, newscasts and video footage, and the listing gives no count for that material. The connector gives Claude direct access to CNA's proprietary database, and the researcher needs an active account, a registered subscription plan, to use it.